A backlog reduction of up to 60%, reached by eliminating false positives among security findings, is the figure Semgrep claims for Autotriage. The feature also suggests which findings a team can defer or ignore. Autotriage is part of Semgrep Assistant, which recommends how to review, triage and remediate findings and which appears with the Coding tools and Cybersecurity tags in "Powered by Claude", Anthropic's list of businesses that use Claude.